Whether a contract needs a Data Processing Agreement/Addendum (DPA) is the first data protection question on Claude's contract review checklist. Further items ask who is the data controller and who the data processor, whether processing is subject to purpose limitation, what security requirements and audit rights apply, what rights and notification obligations cover sub-processors, and whether data must be deleted or returned on termination. The checklist belongs to `/review-contract`, a skill in the legal plugin of Anthropic's knowledge-work-plugins GitHub repository.